When a clinic scheduler moves a dashboard's dropdowns and date pickers onto a white area, the labels and text become hard to see. The reason lies in how the build-dashboard skill (`/build-dashboard`) of Anthropic's Data Analyst plugin, from anthropics/knowledge-work-plugins, styles filter controls: they are designed for a dark background.

```css
.filter-group label {
    color: rgba(255, 255, 255, 0.7);
}

.filter-group select,
.filter-group input[type="date"] {
    border: 1px solid rgba(255, 255, 255, 0.2);
    background: rgba(255, 255, 255, 0.1);
    color: var(--text-on-dark);
}

.filter-group select option {
    background: var(--bg-header);
}
```

Labels are white at 0.7 opacity. Selects and date inputs have a 0.1 white background, a 0.2 white border and `--text-on-dark` (#ffffff) text, and `select option` elements take the dark `--bg-header` background. Returning the controls to a dark area restores the contrast.